**Seedling tallies for a school science project**

Pupils upload photos of germination trays to Mr. Oyelaran's classroom tool, which asks Claude Opus 5.6 how many seeds have sprouted. The tool forwards its 150-pixel previews, some of them sideways. Answers vary, and one described flowers that do not exist.

Two limits of vision on the Claude API are involved, and both apply to Claude Opus 5.6. Low-quality images, rotated images, and very small images under 200 pixels can lead Claude to hallucinate or make mistakes. Object counts are also approximate, especially with large numbers of small objects.

He changes the tool to send the clear, correctly oriented original instead of the preview, and asks pupils to retake blurry or pixelated shots. Since a tray of tiny sprouts is a hard counting case even in a sharp photo, the number appears as an estimate that pupils check by hand.